**Reconciling span-based token sums with total Claude API usage**

A team that sums tokens from its Claude OpenTelemetry spans may end up short of what it actually used. Spans are the individual steps recorded in a trace, and two things can remove them: delivery is only best effort, and a caller that switches off the sampled flag in its `traceparent` header suppresses the spans for that request. Neither situation hides the request from the Usage and Cost Analytics API, which also counts requests that have no spans. Its figures typically include them within 4 hours, so allow for that delay when comparing totals.